**The `state` attribute of an Anthropic telemetry destination**

The Anthropic Terraform provider, which is in public beta, manages an Anthropic organization and its Claude Managed Agents resources as code. One of its resources, `anthropic_telemetry_destination`, describes an OpenTelemetry destination: an OTLP/HTTP endpoint, the request headers sent with every delivery, what the exported spans contain, and which workspaces are covered.

Whether such a destination receives deliveries is reported by its `state` attribute. This attribute is read-only, and Terraform does not change it. It holds two nested attributes, `enabled` and `disabled`. The distinction matters because a workspace's spans go to every enabled destination that covers that workspace.

The `disabled` branch goes one level deeper. Its `reason` attribute, also read-only, records who turned the destination off, either a caller or the API. When the API was responsible, `reason` also says why. Four read-only nested attributes sit under `state.disabled.reason`: `caller`, `invalid_address`, `redirect` and `sustained_failure`.

Written out as paths, the full structure is:

```text
state.enabled
state.disabled.reason.caller
state.disabled.reason.invalid_address
state.disabled.reason.redirect
state.disabled.reason.sustained_failure
```

The schema lists no further fields under `state.enabled` or under any of the four reasons. Details of recent deliveries are kept in a separate read-only attribute, `delivery_health`, whose `traces` block contains `last_error`, `last_error_at` and `last_success_at`. A change to the destination's state moves its `updated_at` time, while changes to `delivery_health` leave `updated_at` as it was.